Removing just one file from a Zoom meeting's cloud recordings takes a different request than deleting the meeting's recordings as a whole. The Zoom plugin for Claude, in the anthropics/knowledge-work-plugins repository, gives both forms in its REST API recordings reference. For one file, the path ends in the recording's ID:

```bash
DELETE /meetings/{meetingId}/recordings/{recordingId}
```

For the meeting's recordings, that last segment is left off:

```bash
DELETE /meetings/{meetingId}/recordings
```